A platform engineer keeps her team's Claude Managed Agents setup in Terraform. A colleague stored a credential in a vault last month, and she wants her configuration to look up its details so that she doesn't copy them by hand.

The Anthropic Terraform provider has a data source for this, `anthropic_beta_vault_credential`, which reads a credential stored in a vault. The provider manages an Anthropic organization and its Claude Managed Agents resources as code. Its only official source address is `anthropics/anthropic`, and `terraform init` installs it from the Terraform Registry.

```hcl
data "anthropic_beta_vault_credential" "shared" {
  vault_id      = var.vault_id
  credential_id = var.credential_id
}
```

Two limits apply. Sensitive fields are never returned in responses, so the lookup can't be used to retrieve them. The provider is also in public beta, and breaking changes may require updates to her configuration.